MCP tunnels entered research preview on the Claude Platform on May 19, 2026. The feature addressed one connectivity case: MCP servers located inside a developer's private network. With MCP tunnels, a developer could connect to those servers. Its status at release was research preview, the same label that fast mode carried at the time.